# Troubleshooting: job results missing after Claude Science app access ended

**Symptom.** You added your work from the standalone Claude Science app to Claude, where Claude Science is now in beta, but the output of a compute job isn't in the project.

**Cause, for SSH jobs.** A job that Claude sent to a cluster or server over SSH doesn't stop when your app access ends. It runs until it finishes or reaches its time limit, and its results don't move to Claude automatically. Files over about 100 MB may also have stayed on the cluster or server.

**Fix.** Collect the files from the remote machine yourself.

1. Locate the scratch directory that the standalone app used there. If you don't remember it, try `$SCRATCH`, `$WORK`, `/scratch/$USER`, `~/scratch`, or `~/.claude-science-scratch`.
2. Wait for the job to finish, log in, and list the job folders:

```text
ls -lt <scratch directory>/.claude-science/jobs/
```

3. Every job has a folder of its own, and the most recently changed one comes first. Copy what you need from the job's folder.

**If the job ran on Modal.** Modal jobs also keep running after access ends, and they keep billing. Their results can be lost unless Claude wrote them to a Modal Volume.

**If the file did come over and you need a local copy.** Open the project on claude.ai or in the Claude desktop app. Select **Files** or **Context**, depending on which one you see, open the file, and select the **Download** icon. Certain file types can't be downloaded, including `.exe` and `.js`.